**Reading a request log to set the prompt cache duration on Claude Haiku 5.5**

A parts-ordering assistant on Claude Haiku 5.5 waits for a mechanic between turns. Haiku 5.5 follows the any-model rules for choosing between the 5-minute default cache and the 1-hour cache, so the decision comes from the gaps between consecutive requests. Three shops produced these tallies, each over 100 gaps:

| Shop | Under 5 minutes | 5 minutes to an hour | Over an hour |
| --- | --- | --- | --- |
| A | 100 | 0 | 0 |
| B | 89 | 10 | 1 |
| C | 90 | 3 | 7 |

**Shop A** answers within seconds and keeps the default.

**Shop B** has 1 gap in 10 in the middle band and few beyond an hour. That passes the threshold for the 1-hour duration, which is about 1 gap in 20 or more.

**Shop C** has 10 pauses over 5 minutes, and 7 of them exceed an hour. At 70%, it is past the mark of about 60% where the default is right again, because such gaps expire either duration.

The 1-in-20 threshold is deliberately cautious. The break-even, worked out from token counts, sits near 1 turn in 30 on Claude Sonnet 5.5 and Claude Opus 5.5. On Sonnet 5.5, Anthropic found the two settings about equal within run-to-run variation at 1 paused turn in 20, and the 5-minute setting 54% costlier at 1 in 10. Prices put other models, Haiku 5.5 included, in the same range, since current models share their cache-write multipliers and no cache read exceeds a tenth of the input price.

On Opus 5.5, Sonnet 5.5, Claude Fable 5.1 or Claude Fable 5.2, check the model-specific rules first, because they take precedence.